Staff at a furniture manufacturer want Claude to query a parts catalog on the factory network. The developer has just created a signing authority, issued a server certificate from it, and is about to deploy that certificate straight away.

One step has to come first. An MCP tunnel in Claude Enterprise that uses your own certificates needs the certificate authority (CA) added to the tunnel before any certificate from it is deployed, because requests fail unless that CA is active on the tunnel.

Adding the CA takes three things:

* OpenSSL 3, which prints the fingerprint used to confirm the upload.
* An Owner, who adds the file in claude.ai.
* A `ca.crt` file from a CA that is dedicated to the tunnel and meets the CA certificate requirements.

A CA that the manufacturer also uses for its other systems isn't dedicated to the tunnel, so it doesn't qualify.